**Reply to an internal ticket: "Can we seed new chats with last week's reasoning?"**

Your ticket describes copying `thinking` blocks from a finished Claude Mythos 5.1 conversation into a new one, and a retry loop that keeps hitting 400s. Claude Mythos 5.1 has preserved thinking, which binds every block to the conversation that produced it.

Reasoning cannot move to a new conversation. A block sent elsewhere fails as `kind=unrelated` / `pattern=foreign_prefix`. When that appears unintentionally, the cause is a session-keying bug rather than an edited prefix, and the key is what to fix. One case keeps the reasoning: a branch that replays the original history unchanged up to the fork point. Every other new conversation begins from a summary.

For your feature, use the shape recommended for client-side compaction. Condense the old conversation into one message, send it with the new user turn, and replay no earlier turns or thinking. As an ordinary user message, the summary holds nothing for the check to refuse.

Your retry loop has a separate flaw: it deletes only the block named in the 400. The API accepts removals only when the remaining blocks form a contiguous window, meaning the oldest run, the newest run, or both are gone. Adjacent blocks in one turn count as one, and after a compaction block the front is the oldest thinking following it. Strip from the rejected block through the end instead. If the history includes `role: "system"` messages or two consecutive messages with the same role, strip all thinking. Then persist the strip, or the next request will resend the refused blocks.